Putting a colleague in a spreadsheet cell takes the @ key: type it and pick someone from your organization, then click the cell to add further people. This works in Claude Sheets, the beta spreadsheet inside Claude, on Team and Enterprise plans. For dropdowns, checkboxes, and dates, right-click the cell, select "Insert," and choose "Dropdown," "Checkbox," or "Date." A date can be edited in a date picker by double-clicking it, except when it is the result of a formula.